**I maintain a model allowlist per cloud. Do I need separate adaptive thinking lists for Google-managed Google Cloud and Anthropic-hosted Foundry?**

One list serves both. Claude Models on Google Cloud (Google managed) and Microsoft Foundry (hosted on Anthropic) support adaptive thinking, in which Claude determines per request whether and how long to think, on the same 17 models through the Messages API:

* **Claude Fable:** 5.2, 5.1, 5
* **Claude Mythos:** 5.2, 5.1, 5
* **Claude Opus:** 5.6, 5.5, 5, 4.8, 4.7, 4.6
* **Claude Sonnet:** 5.6, 5.5, 5, 4.6
* **Claude Haiku:** 5.5

Keep a separate entry for Microsoft Foundry (hosted on Azure), whose list has seven models.